**Someone told me voice input doesn't work at all in Claude's Linux app. I dictate most of what I write, so is that true?**

That's overstated. In Claude Desktop on Linux (beta), dictation in chats works. The missing piece is the "Dictate a new chat message" shortcut, which isn't available on Linux.

For dictating outside of Claude chats, there is quick write, a beta feature that lets you dictate in almost any app on X11. Quick write is offered for this on the Free, Pro, Max, and Ultra plans. Check both your plan and whether your session runs on X11 before relying on it.